**`-f values.yaml` and `--version` in a routine tunnel upgrade**

`-f values.yaml` and `--version` belong on every upgrade of Anthropic's Helm chart for Claude Platform MCP tunnels (research preview). The version flag stops Helm from pulling a newer chart unexpectedly. The values file should be complete; relying on `--reuse-values` risks Helm's deep merge silently leaving deleted routes in place. This form covers edits to routes, replica count or NetworkPolicy:

```bash
helm upgrade mcp-tunnel \
  oci://us-docker.pkg.dev/anthropic-public-registry/charts/mcp-tunnel \
  --version 2.1.0 \
  -n mcp-tunnel \
  -f values.yaml
```